"Always use a workflow run" is the instruction to keep out of a Claude Managed Agents (beta) system prompt. A dynamic workflow run spends tokens on every agent it involves, so runs should be reserved for tasks that need them. The better approach names concrete cases: checking many sources or scanning a whole repository gets a run, and small requests are done by the agent directly.

```text
Start a workflow run when a request means checking many sources. Look up one or two sources yourself.
```

Naming both kinds of task is what the system prompt's trigger line is for.